Inserting a block and deleting a block are the two block operations named in one tool list on the Claude marketplace. The insert operation appears as `canvas_insert_block`, and the delete operation appears as `canvas_delete_block`. That pair of tools is part of the listing for Zoom Canvas, which users connect to Claude to create, find, edit and share documents.